**`chunk_by_section` and step 1 of the RAG flow**

`chunk_by_section` is the Python function that performs step 1 of the five-step RAG (Retrieval-Augmented Generation) flow in the Claude Academy course "Claude with Amazon Bedrock". The code reads the sample report into a string and passes that string to the function, which breaks the report into logical sections, called chunks, that can be processed independently.

```python
with open("./report.md", "r") as f:
    text = f.read()

chunks = chunk_by_section(text)
```